# How to investigate empty CloudWatch logs in the Long-Horizon Coding Agent Demo

Anthropic's archived repository `anthropics/riv2025-long-horizon-coding-agent-demo` holds an autonomous agent that builds full-stack applications from GitHub issues on AWS Bedrock AgentCore. Its deployment notes, `LEARNINGS.md`, describe a logging problem that was left unresolved.

**Recognize the symptom.** Python `logger.info()` calls made inside the agent container may never reach CloudWatch, even once the `-DEFAULT` log group suffix and the IAM permissions have been corrected. The `otel-rt-logs` stream gets created, which confirms that the ADOT sidecar (the OpenTelemetry, or OTEL, component beside the container) initialized. The stream nonetheless stays empty.

**Know the suspects.** `LEARNINGS.md` offers three possible causes and confirms none of them:

1. The container entrypoint does not wrap Python with `opentelemetry-instrument`, so auto-instrumentation of Python logging is never activated.
2. Exporting logs may require the environment variable `OTEL_LOGS_EXPORTER=otlp`, which is not set by default.
3. The ADOT sidecar may forward traces and metrics only, and not Python logs.

**Run the suggested checks.**

1. Open the `Dockerfile` and see whether its `CMD` or `ENTRYPOINT` includes `opentelemetry-instrument`.
2. Add this setting to the runtime environment variables and test again:

   ```
   OTEL_LOGS_EXPORTER=otlp
   ```

3. Find out whether using `logger.info()` rather than `print()` makes a difference. OTEL auto-instrumentation patches Python's `logging` module and does not patch `print`.

**Watch the issue thread in the meantime.** The container posts comments to the GitHub issue through direct API calls. `LEARNINGS.md` calls those comments the most reliable observability channel until the logs are fixed.